**Q: My practice is mostly maritime, with some amicus-only work. None of the settings in the Product Counsel plugin's interview describe me. Should I pick the closest one?**

No, say that none fits. The `cold-start-interview` skill in Anthropic's product-legal plugin (anthropics/claude-for-legal) covers practices outside the standard settings, naming international arbitration, public international law, amicus-only work, academic consulting, pro bono panel, tribal court, military justice and maritime as examples. It tells Claude to invite you to describe your practice in your own words, build the profile from that free-form description, and flag which template fields were filled, adapted, or left empty because they don't apply. The skill gives its reasoning: "A profile built from a forced fit is worse than a sparse profile built from what's actually true."